**Auditing reads of the Compliance API itself**

*Does the Claude Compliance API log its own usage, and can I count on that log being complete?*

It logs most of it. Most calls emit a `compliance_api_accessed` activity, and ingesting these into your SIEM (security event system) records who queried compliance data and when. Filter the Activity Feed with `activity_types[]=compliance_api_accessed`. For each result whose `actor.type` is `api_actor`, read `actor.api_key_id` in your client; it identifies the specific Compliance Access Key or Admin API key behind the call.

The log is not complete, though. Some calls leave no activity in the feed, and that includes calls that succeed. A stretch with no `compliance_api_accessed` records therefore does not show that nobody queried the data.